Client-side MCP helpers are functions in the Anthropic SDK that convert between Model Context Protocol (MCP) types and Claude API types. They serve developers who manage their own MCP client connection, for example to a local stdio server or to use MCP prompts and resources. Paired with an MCP SDK for the same language, such as the TypeScript MCP SDK, the helpers remove the need for manual conversion code. The Rust SDK does not include them.